Flagged transcripts sometimes show real misuse that matches none of the categories listed in the Safety Case, the file that Enterprise Frontier Safeguards (EFS) automated review puts in the bucket on Amazon Bedrock. The response then uses the category `other`. When categories do match, copy only the ones the investigation confirmed from the Case's `policy_categories`, four at most. Either way, the response's `determination` field is set to `violation`, as in this excerpt:

```json
"determination": "violation",
"policy_categories": ["other"]
```